Catching logic errors, intent gaps and security flaws before a coding agent's code reaches Git is the stated job of one plugin in the Claude marketplace. Its listing says the plugin works next to the agent as a pair programmer and hands the fix back once it has found a problem. That plugin is Verity by Codacy.